A board member of a literacy charity asks the person who manages its Claude settings how the organization's information is treated, and adds that she would like to confirm the answer herself. A spoken reassurance will not satisfy her. The Anthropic webinar "Claude for Nonprofits: An Admin's Guide to Data Handling and AI Policy", available on demand, prepares an admin for this request. It gives answers in writing to how Claude handles a nonprofit's data on Team and Enterprise. Those answers come with links to public pages that the nonprofit's ED, board or counsel can check. The admin can pass along the written answers together with the links, so the board member reads the public pages directly instead of relying on the admin's summary.